**Worked example: from sales rates to an order status**

This example applies the inventory-planner skill from Anthropic's small-business plugin (anthropics/knowledge-work-plugins) to a Merv 11 filter, SKU FLT-2025, with 38 units on hand and none inbound. The 10-day lead time is an assumption for illustration.

The skill has Claude compute two velocities for every item: units sold in the last 7 days ÷ 7, and units sold in the last 28 days ÷ 28. Neither is discarded, since the gap between them is informative. Here they are 5.8/day and 4.1/day.

`stockout_velocity` is the higher rate, 5.8:

```
days_of_cover = (stock_on_hand + units_on_order) ÷ stockout_velocity
buffer = min(30, max(7, lead_time_days ÷ 2))
```

Cover is 38 ÷ 5.8, about 6.6 days. The safety buffer is 7 days or half the lead time, whichever is larger, up to a cap of 30. Half of 10 is 5, so the buffer is 7 and lead time plus buffer is 17 days.

| Days of cover | Status |
|---|---|
| Below lead time | Too late |
| Below lead time + buffer | Order now |
| Under 45 | Order soon |
| 45–120 | Fine |
| Over 120 | Overstock |

At 6.6 days the filter is "Too late": ordering now shortens the stockout gap but does not close it. Inbound stock counts and changes the result. With 40 units on order, cover is about 13.4 days ("Order now"); with 80 it is about 20.3 days ("Order soon", for the next cycle). Ignoring an imminent delivery produces false alarms that train the owner to skip the urgent list.

The report should name the rate behind each number, as in "running out on the 5.8 rate, ordered on the 4.1 rate", so the owner can quickly override either. The skill forbids calling both "planning velocity", because they differ on the items that matter most.